The ATAC preparation step of the MultiVI reference, in the scvi-tools skill of Anthropic's bio-research plugin, works on the peak matrix `adata_atac`. Peaks are filtered with `min_cells=10`, and accessibility is binarized so that any value above zero becomes 1. If more than 50,000 peaks remain, only the 50,000 with the highest summed accessibility are kept. The final matrix is copied to `layers["counts"]`.

```python
adata_atac = mdata.mod['atac'].copy()
sc.pp.filter_genes(adata_atac, min_cells=10)
adata_atac.X = (adata_atac.X > 0).astype(np.float32)
if adata_atac.n_vars > 50000:
    peak_accessibility = np.array(adata_atac.X.sum(axis=0)).flatten()
    top_peaks = np.argsort(peak_accessibility)[-50000:]
    adata_atac = adata_atac[:, top_peaks].copy()
adata_atac.layers["counts"] = adata_atac.X.copy()
```